**Working out what changed in a Claude Tag domain entry**

*Got a `ccr_agent_proxy_rule_updated` event. How do I get the diff?*

Build it from two events. A Claude Tag rule event in the Activity Feed describes the domain entry as it stands after the change, so find the previous event that has the same `rule_id` and compare the two. That earlier event can be the `ccr_agent_proxy_rule_created` event or an earlier `ccr_agent_proxy_rule_updated` event. If `action` was `allow` before and is `deny` now, for example, an allow entry became a block entry.

Two limits apply. The feed records changes only while the Compliance API is on for your organization, so an earlier change may have no event. The comparison also won't reveal edits to path pattern text. The Claude Tag API is in beta, for Claude Enterprise organizations only.